Midway through a long run, an appointment booking service's checker starts failing: proofs for some Anthropic access events don't lead to the root hash fetched at the start. A teammate suggests using whatever root arrives with each proof.

In the Access Transparency transparency log (beta, Compliance API), an inclusion proof response can carry a different checkpoint (the log's signed commitment to its entries) from the one you hold. You can use it, but only after these checks:

1. Compare its origin line byte for byte with `axt.anthropic.com/<your organization UUID>`.
2. Verify its signatures from the required keys.
3. Link it into your history with a consistency proof, which shows one log state extends another unchanged.

Then walk the event's audit path to that checkpoint's root hash. Adopting the root unchecked would mean trusting unverified API output.